Claude Duet, Anthropic's app in which Claude acts as a proactive agent for busy professionals, had a research preview. Anthropic says the app has evolved since that preview in three ways: better follow-through, smarter check-ins and suggested tasks, and deeper integration across Claude products. Anthropic listed this evolution as a topic of its Dec 17, 2026 webinar on the app.